**Clinical registries, data abstraction and the gap Carta Healthcare's Lighthouse addresses**

A clinical registry collects standardized data on patients who share a common diagnosis, procedure or condition. Hospitals submit to registries for three purposes: to benchmark outcomes, to identify gaps in care and to drive quality improvement. The value of a registry is limited by the data that feeds it.

Producing that data is called clinical data abstraction, the conversion of patient records into registry-ready data. A trained abstractor reads through charts, interprets physician notes, reconciles conflicting documentation and applies clinical judgment where the record is not clear. Anthropic's April 8, 2026 article on Carta Healthcare gives the time involved: a routine case can take 60 minutes, and a complex one can take five or six hours. For a large health system, the total exceeds 11,000 hours of skilled labor a year for one registry program.

The same article explains why traditional automation has not closed this gap. Rules-based systems and natural language processing (NLP) can handle predictable documentation, but clinical language is rarely predictable. One hospital may record a finding in a structured field while another leaves it as free text inside a clinical note. Edge cases multiply and context matters. When automation gets an answer wrong, the result is flawed quality data that undermines the registry entirely.

Carta Healthcare built software to close the gap at scale. Its clinical data abstraction platform, Lighthouse, uses Claude to reason across clinical documentation as a trained abstractor would.